How many support tickets fit into one request? A developer of a customer feedback analyzer answered that once, while on Claude Opus 4.6, and hardcoded the number. The monthly spending forecast relies on the same tokens-per-ticket figure. With a move to Claude Opus 5.6 ahead, the finance lead simply multiplied the old figure by the new price.

That shortcut is unreliable. Claude Opus 5.6 costs less per token than Claude Opus 4.6, Opus 4.5 and Opus 4.1, but the same text can take more tokens on it. When migrating Messages API code from any of those three models, allow for higher token counts in both limits and estimates. Here that means leaving more room in the tickets-per-request cap and rebuilding the forecast from token counts observed on `claude-opus-5-6`.